"Do we lose role-based access and signed requests if we leave Bedrock?" asks the platform engineer at a bike-repair booking service that uses Claude to triage repair descriptions.

The answer is no. Claude Platform on AWS, operated by Anthropic with authentication provided by AWS, still supports IAM with SigV4, the AWS request-signing method. What changes is the signing context. One name serves as both the SigV4 service name and the IAM action namespace:

| Integration | Host | Name |
| --- | --- | --- |
| Bedrock Mantle | `bedrock-mantle.{region}.api.aws` | `bedrock-mantle` |
| Bedrock Runtime | `bedrock-runtime.{region}.amazonaws.com` | `bedrock` |
| Claude Platform on AWS | `aws-external-anthropic.{region}.api.aws` | `aws-external-anthropic` |

The engineer therefore updates the signer to use `aws-external-anthropic` and rewrites the IAM policy around actions in that namespace. Renaming alone is not enough, because Claude Platform on AWS also needs two AWS Security Token Service (STS) actions.